The compliance-check skill, part of the legal plugin in Anthropic's knowledge-work-plugins GitHub repository, keeps a table titled "Other Key Regulations to Monitor" for privacy laws beyond GDPR and California's CCPA/CPRA. It has seven entries: LGPD (Brazil), POPIA (South Africa), PIPEDA (Canada, federal), PDPA (Singapore), the Privacy Act (Australia), PIPL (China) and UK GDPR (United Kingdom). The skill states that it does not provide legal advice, that regulatory requirements change frequently, and that current requirements should always be verified with authoritative sources.